Anthropic's case study on micro1, a recruiting company that uses Claude for technical interviews, described three failings of traditional technical recruiting. Resumes on their own cannot determine who is eligible for an interview. Manual screening calls consume countless recruiter hours. Take-home tests provide little real insight into a candidate's abilities, because up to 85% of candidates use AI to complete the exercises.